**Which host, and which part of the request**

A C# developer building a library-acquisitions agent has two rules for a stored Notion key: it goes only to Notion, and it goes only in headers. She assumes one setting covers both.

Claude Managed Agents (beta) splits them on an `environment_variable` vault credential, whose secret replaces a placeholder as requests leave the sandbox. `allowed_hosts` inside `networking` selects the hosts that receive substitution. `injection_location`, an optional object beside `networking`, has the booleans `header` and `body` and selects the request parts. The two are independent, so she sets both:

```json
{
  "networking": {"type": "limited", "allowed_hosts": ["api.notion.com"]},
  "injection_location": {"header": true}
}
```

In the C# and Go SDKs the field is `InjectionLocation`, and in Java and PHP it is `injectionLocation`. The domain must also be allowed at the environment level for the agent to reach it.